To build a business pulse report, Claude needs to know which connector tool supplies each part, and whether to call those tools one after another or all at once. Anthropic's Small Business plugin answers both questions in one file. Every pulse section is matched to the MCP tool behind it, and Claude is told to send all the calls together in a single parallel batch instead of fetching serially. That file is `data_sources.md`, a reference for the business-pulse skill in the repository anthropics/knowledge-work-plugins.